When a task mentions a name or acronym that Claude's workplace memory cannot explain, Claude asks the user. It first tries to decode the people, projects, acronyms, tools and links in each task, noting which tasks decode fully and which leave gaps. The unknowns are then grouped into questions such as "What's Phoenix?" or "Who is Maya?", and the replies are saved to the appropriate memory files: people/, projects/ or glossary.md. This decode-and-fill procedure is part of the `update` skill in Anthropic's productivity plugin, from the anthropics/knowledge-work-plugins repository.